**Q: I'm new to purchasing and comparing supplier bids takes me all afternoon. What does Claude for Manufacturing do when building the request that goes out?**

The plugin's `supplier-quote-request` skill builds the package for suppliers and tells you exactly what a complete package needed that it could not find. It mandates the shape the bids come back in: unit price at each quantity, tooling priced separately, and lead time split. That lets you compare bids directly instead of normalizing three different formats. Two safeguards apply. If the drawing revision in your library disagrees with your ERP (enterprise resource planning) system, the skill stops outright. If a part turns out to have exactly one qualified supplier, it says so loudly.